A Team or Enterprise plan, a Claude Code version older than v2.1.349, or a session begun somewhere other than claude.ai/code, the Desktop app, or the mobile app each prevents MCP skills from working in one particular mode. A setup that meets even a single one of those conditions gets no support for skills from MCP servers there. The mode these restrictions belong to is `claude remote-control` server mode.